**Handing state to the Claude refusal fallback middleware: Python, C#, TypeScript, Go**

The beta middleware that retries refused Claude requests accepts a state object. Python and C# supply it through a block. In Python you write `with state:` after calling `BetaFallbackState()`:

```python
state = BetaFallbackState()
with state:
    ...
```

C# writes `using (state.Use())` on an object from `BetaFallbackState.Create()`. TypeScript sets the `fallbackState` request option to a `new BetaFallbackState()`. Go calls `betafallback.WithBetaFallbackState(state)` with a value built as `&betafallback.BetaFallbackState{}`. The type is named `BetaFallbackState` in all four languages.